**"Host key can't be checked" in Claude Desktop on Windows**

"Host key can't be checked" is a message in Claude Desktop's SSH connection test. On a Windows device it can mean that `ssh-keygen.exe` is missing. The matching error card belongs to the group "Host needs the OpenSSH client", so the absent program doesn't always appear under the error "SSH host key verification failed".